`EXEMPT_FROM_AUTO_MODE` is an exemption table used by the workflow hardening check of the anthropics/claude-agent-sdk-typescript repository. Jobs that cannot meet the auto permission mode protection, which normally means passing `--permission-mode auto` in `claude_args`, are entered there with a reason. The repository's CLAUDE.md attaches a condition: a job in `EXEMPT_FROM_AUTO_MODE` "must set no permission mode at all."